A freelance translator named Tomasz pays for a Claude plan and uses it for drafting. A colleague mentions that Claude cleared hundreds of marketing emails out of her Gmail, and Tomasz wonders whether he needs a different subscription to try the same thing.

He doesn't. That work is done by Claude in Chrome, a Chrome extension available to all paid plan users. Getting started takes two steps: install the extension, then sign in with his Claude account. Pinning the extension to the Chrome toolbar keeps it within quick reach, which helps if he expects to use it often.

With that done, Tomasz can log into Gmail and ask Claude in Chrome to scan for promotional emails and list them for review before anything is deleted.